**Q: Can a subagent compact its context sooner than the main conversation does? And can my client find out the Claude Code version before sending anything to the model?**

Both became possible in version 0.3.296 of the TypeScript Claude Agent SDK.

That release added `autoCompactWindow` to `AgentDefinition`. Set it on a subagent's definition so the subagent can auto-compact earlier than the main conversation's window.

It also added `claude_code_version` to the `initialize` control response. Because the value comes back with `initialize`, a client knows the version of the Claude Code CLI before the first turn and doesn't need to run a turn to learn it.